**Missing-script rule for `Stop` and related Claude Code hooks**

`Stop`, `SubagentStop`, `TaskCompleted` and `TeammateIdle` hooks, along with a plugin's `UserPromptSubmit` hook, have an exception to exit code 2 in Claude Code. When stdout is blank and stderr contains `No such file` or `can't open` in any letter case, Claude Code assumes the script is missing and treats exit 2 as a non-blocking error. Correct the script path if it's wrong. Otherwise, print a block decision with a reason and exit 0:

```bash
echo '{"decision": "block", "reason": "Test report not found"}'
exit 0
```